A 1.4 Å probe, protein heavy atoms only, and the Shrake–Rupley accessibility method are the settings behind the structure-based developability descriptors for a public panel of marketed, clinical-stage and research proteins. Those settings apply only to references for which a structure exists; the other descriptors come from the sequence. The calculations were done with Biopython for the back-tests page of Binder Gauntlet, the de novo miniprotein binder design skill in the anthropics/life-sciences repository.